Omar, an on-call reliability engineer, spots a true-or-false health field in the Terraform output for his team's connected buckets. He considers wiring it to the pager so that a broken bucket wakes someone up.

Anthropic's reference for the `anthropic_beta_external_storages` data source (Anthropic Terraform provider, public beta) says not to use it for monitoring. The `active`, `available` and `draining` blocks under an item's `status` each expose `healthy`, a Boolean that tells whether the bucket passed its latest recorded check. It can stay `true` after the bucket stops working, so an alert built on it could remain silent during a failure.

The same three blocks expose `last_checked_at`, the time when that latest recorded check ran, in RFC 3339. Reading `status.active.healthy` beside `status.active.last_checked_at` shows Omar how old the verdict is, but his alerting needs a different signal.